**Q: My understanding is that when I run /math-proof:siege, my own Claude Code session does the proving and the sub-agents just double-check it. True?**

That isn't how it works. The siege skill of the math-proof plugin makes your Claude session the orchestrator, which neither does the mathematics nor judges it. Judging is handled by fresh `math-proof-judge` subagents, one per step. The reasoning is handled by fresh `math-proof-worker` or `math-proof-worker-deep` subagents, one per query, where a query is a self-contained question that the judge writes. The round number fixes which of the two worker types is used. The orchestrator launches a fresh sub-agent for every judge step and every worker.